The `aia-generation` skill in Anthropic's claude-for-legal repository has Claude ask about stage, scale and history when it takes in an AI system for impact assessment. Stage has four options: proposed and not yet built, in pilot, live in production, or live and scaled. Scale covers roughly how many individuals are affected per month or year and how long the system has been running. History covers whether the system was assessed before and whether its decisions have been challenged, appealed or reversed.